# Design note: prompt caching for an assistant whose users step away

**Context.** This assistant runs on the Claude API Messages API. Users often leave for longer than 5 minutes and then continue the conversation. The prompt cache offers a 5-minute and a 1-hour duration, and an expired entry has to be written again.

**Decision.** Conversations begin on the 1-hour duration.

**Reason 1: responsiveness.** In Anthropic's measurements on Claude Sonnet 5 and Claude Opus 5, the 1-hour setting kept the first turn after a pause at the latency of a warm cache.

**Reason 2: the choice can be reversed.** Anthropic tested duration changes on Claude Fable 5.1, Claude Opus 5.5, Claude Sonnet 5.5 and Claude Haiku 5.5. Stepping down from 1 hour to 5 minutes left the cache intact: the 5-minute request read all that was cached, and its only write was the new turn.

**Rejected: start at 5 minutes and upgrade when the user goes idle.** Sending the unchanged prompt with the 1-hour duration looks like an upgrade, since the request does hit the 5-minute entries. On those four models it did not lengthen their life, and 8 minutes later the same request read nothing.

**Rejected for now: keep-alive requests.** These are minimal requests that refresh a 5-minute entry during a pause. They can cost less than the 1-hour setting on Claude Sonnet 5.5 when pauses are occasional, but the saving relies on the requests succeeding. In one Claude Sonnet 5.5 triage run, timeouts hit 2 keep-alive requests out of 39, and the cache expired ahead of those two turns. Cache writes rose to 214,000 tokens from the 80,000 to 85,000 seen in the other runs, and the session's cost exceeded that run's 1-hour session by 38%. The option can be reopened once the team monitors those timeouts.